What is retained when a request to Claude includes a schema? The prompt and the output aren't stored, but the JSON schema is cached for as long as 24 hours after its last use. Setting `strict: true` on tools (strict tool use) is treated identically, as it runs through the same grammar pipeline. These terms describe the qualified Zero Data Retention (ZDR) eligibility of structured outputs on Claude Platform, under which restrictions apply to Covered Models.